# Pre-Launch Checklist for a GitHub-Connected Managed Agent (Go SDK)

Run through these checks before shipping Go code that uses Claude Managed Agents (beta) with the GitHub MCP server. An agent is the stored configuration made by `client.Beta.Agents.New`, a session is made from it by `client.Beta.Sessions.New`, and a vault holds MCP credentials.

1. **The agent parameters contain no secret.** Search the arguments of `client.Beta.Agents.New` for tokens. Only the server's name and URL should appear there. Credentials for that URL are kept in a vault, which is attached at session creation.

2. **The GitHub server is declared exactly.** `MCPServers` should hold `anthropic.BetaManagedAgentsURLMCPServerParams{Name: "github", URL: "https://api.githubcopilot.com/mcp/"}`.

3. **The toolset repeats the declared name.** Look in `Tools` for `anthropic.BetaManagedAgentsMCPToolsetParams{MCPServerName: "github"}`.

4. **The agent version is pinned if you need a specific one.** Pinning means filling `anthropic.BetaManagedAgentsAgentParams` with both `ID` and `Version` and passing it through the `OfBetaManagedAgentsAgent` variant.

5. **The field name matches your SDK release.** Go SDK 2.16.0 and earlier call that variant `OfBetaManagedAgentsAgents`, with a trailing "s".

6. **Async tools are switched on if you want them.** `AsyncTools` takes a union whose `OfEnabled` variant points to a struct that can be left empty.

A session call that passes the session-side checks on an SDK newer than 2.16.0 reads:

```go
session, err := client.Beta.Sessions.New(ctx, anthropic.BetaSessionNewParams{
    Agent: anthropic.BetaSessionNewParamsAgentUnion{
        OfBetaManagedAgentsAgent: &anthropic.BetaManagedAgentsAgentParams{
            ID:      agent.ID,
            Version: anthropic.Int(agent.Version),
        },
    },
    EnvironmentID: environment.ID,
    VaultIDs:      []string{vault.ID},
    AsyncTools: anthropic.BetaManagedAgentsSessionAsyncToolsParamsUnion{
        OfEnabled: &anthropic.BetaManagedAgentsSessionAsyncToolsEnabledParams{},
    },
})
```